**Q: I look after Mac and Windows machines, and we also call Claude Code through the SDK. Can I deliver managed settings with native OS mechanisms, and why did some early telemetry events have no account info?**

Claude Code 2.1.51 dealt with both. Starting with that release, managed settings can be set via macOS plist or Windows Registry.

The missing account info came from a race condition in which early telemetry events lacked account metadata. Version 2.1.51 eliminated it by adding three environment variables that let SDK callers provide account info synchronously:

```
CLAUDE_CODE_ACCOUNT_UUID
CLAUDE_CODE_USER_EMAIL
CLAUDE_CODE_ORGANIZATION_UUID
```

The changelog points to https://code.claude.com/docs/en/settings#settings-files for more on managed settings.